**Q: What URL should my MCP Server Card live at? Is there one mandatory path?**

No single path is mandatory, but one is recommended. Under SEP-2127, the Model Context Protocol proposal created on 2026-01-21, a Server Card (the metadata document that describes an MCP server before a client connects) can be hosted at any unreserved URI. The proposal reserves this location as the recommended one:

```
<streamable-http-url>/server-card
```

In other words, take the server's Streamable HTTP URL and append `/server-card`. For domain-level discovery, an AI Catalog can link to the card or embed it. Because SEP-2127 is a Final, historical record, confirm the requirements against the current MCP specification and its changelog.